A systems administrator at a property company looks after its Yardi setup. The leasing staff have asked to query their deal records through Claude, and he wants to know which controls would apply to those conversations. The staff are asking for the Yardi Deal Manager plugin, which connects Yardi Deal Manager data to Claude for conversational questions about deals, tenants, properties, vacancies and CRM records. Its Claude marketplace listing addresses his question in one sentence: "All interactions operate within the security and governance controls of your existing Yardi configuration." According to the listing, then, the controls that govern the plugin's interactions are the ones in the company's existing Yardi configuration, and the statement covers all interactions. For the administrator, the configuration he already maintains is the place to look.